**`client.Organization.Academy.Enrollments.List`**

`client.Organization.Academy.Enrollments.List` lists an organization's Academy enrollments in Anthropic's Go SDK. It takes a context and a query of type `anthropic.OrganizationAcademyEnrollmentListParams`, calls GET /v1/organizations/academy/enrollments, and returns `*pagination.PageCursor[anthropic.AcademyEnrollment]` with an error. No other method exists on `client.Organization.Academy.Enrollments`, so the service has no `Get`, `New`, `Update` or `Delete`.

```go
// query: anthropic.OrganizationAcademyEnrollmentListParams
page, err := client.Organization.Academy.Enrollments.List(ctx, query)
```